**Two tool problems that look alike on the Claude API**

One team has a big catalog of tools and cannot predict which few a request will need. Another team knows exactly when a tool should appear or vanish, because its own code tracks that state. The first team wants discovery, which is the job of tool search: Claude locates the tools on its own. The second wants control, which comes from mid-conversation tool changes, the beta in which the application sends `tool_addition` or `tool_removal` blocks (unavailable on Claude Sonnet 5).